`server_tool_use`, within a Claude Managed Agents `session.usage` event, holds request counts for two server tools. `web_search_requests` counts web searches and `web_fetch_requests` is the corresponding count for web fetch. The second one is only informational. Web fetch is not metered, so `web_fetch_requests` is currently always 0, whatever the agent fetched during the session.